**We require a person to approve what our agents do. Doesn't Anthropic treat human approval as enough to keep an agent safe?**

No. In "How Anthropic secures its agents," Anthropic holds that giving an agent real access means planning for three things: overreach, hijacking and misuse. Its position is that human approval alone won't catch all three. For that reason Anthropic starts from what it calls a harder assumption, which is that "any single layer can fail." Under that view, a person's sign-off cannot be the only safeguard for an agent with real access, since it is a single layer.